**Decision guide: is building on Bubble from Claude a fit?**

Bubble is a visual builder for web and native mobile apps, and the Bubble MCP (beta) lets Claude build on it. These questions match common situations to what Bubble's Claude marketplace listing states.

*Is your project the kind people build there?* Bubble says founders and teams use it for SaaS products, marketplaces, client portals and internal tools, and that more than 6 million builders use it.

*Do you want to avoid setting up infrastructure?* The app runs on Bubble, so according to the listing you have no separate host, database or login system to arrange. Hosting, security, user accounts and privacy rules, which control who sees what, are included.

*Will you maintain the app without writing code?* Bubble describes itself as fully visual, with no code required. Claude's work stays visible and editable in the Bubble editor. You can read the logic there as plain-language steps, correct what is wrong on your own, and continue making changes once the chat is over.

*Have you already begun in Claude Code?* You can ask Claude to import that app into Bubble and keep building on it visually.

*What limits apply?* Bubble AI credits are not used when you build through Claude. Your Claude plan's usage limits may still apply. The listing says it is free to get started.